**Identifying an OAuth client secret in compliance records**

Records of OAuth client secrets being created or revoked in the Claude Compliance API feed (`GET /v1/compliance/activities`) point to the secret by a tagged identifier, which should not be mistaken for the secret value itself. They also name the app involved by its tagged ID in `oauth_app_id`. On both `platform_oauth_app_client_secret_created` and `platform_oauth_app_client_secret_revoked`, the field that holds the secret's identifier is `oauth_client_secret_id`.